**Walkthrough of one run: a Go deployment assistant in three phases**

This assistant helps an operator release a web service. It is built on the beta tool runner in Anthropic's Go SDK, which handles the loop between Claude and the tools.

**Setup.** The runner can be driven three ways: `RunToCompletion()` for a one-shot run, `All()` to iterate over each message, or `NextMessage()` to take one step at a time. The assistant uses `NextMessage()`. A streaming version would start from `NewToolRunnerStreaming()` and use `AllStreaming()`. Two constants go into `Betas`: `anthropic.AnthropicBetaInlineTools2026_09_15` and `anthropic.AnthropicBetaCompact2026_09_04`.

**Phase 1: investigate.** Claude works with a log-reading tool, and the history grows. When the investigation ends, the program has the history replaced with a summary, which depends on the compaction constant:

```go
runner.CompactBeforeNextTurn(anthropic.BetaCompactionConfigUnionParam{})
```

**Phase 2: switch tools.** The log reader is finished and a deploy tool is now wanted. Both calls depend on the inline-tools constant:

```go
runner.RemoveTools(logTool)
runner.AddTools(deployTool)
```

**Phase 3: deploy with approval.** The operator must agree before anything ships. Human approval is one of the recognized reasons for writing a manual loop, where the application executes tools itself. This assistant is already on the runner, so it takes the alternative: the approval gate sits inside the handler of `deployTool`, the function that runs when Claude calls that tool.